`invalid_grant` on a Sign in with Claude token refresh can mean that the user unlinked the app on claude.ai. Unlinking ends the sign-in connection, the lasting link between the app and the user's Claude account, and its refresh token stops working at once. This is one of several possible causes of the error. Sign in with Claude is a beta service, so its behavior can change.